**Q: I figure the pulse just tells me something like "4 invoices overdue" and I go look them up myself. Is that how it works?**

Not for invoices that are well overdue. The business-pulse skill in Anthropic's Small Business plugin has an overdue threshold: any single invoice more than 30 days past due gets named explicitly in the pulse, "not just counted," in the words of its thresholds file. If one customer's invoice is 45 days late, the pulse is meant to identify that invoice rather than fold it into a tally. This rule sits alongside the separate color rating for accounts receivable aging.